Authentication, permissions and Slack formatting are three things taken care of automatically when Claude Cowork works with Slack through a marketplace plugin, according to that plugin's listing on claude.com. The user's part is to connect a Slack workspace and then interact naturally with channels and conversations. The plugin described this way is the Slack plugin.